Before a reply reaches a Linear issue, the bridge in Anthropic's Linear × Claude Managed Agents quickstart needs evidence that it started the session itself, because other holders of workspace credentials can forge the routing metadata. The evidence is a keyed hash whose key derives from `LINEAR_CLIENT_SECRET`, a value kept inside the bridge. The hash covers the organization ID, the Linear session ID and the Claude session ID. `src/managed-agents-webhook.ts` rebuilds it and does a constant-time comparison ahead of any post. The stored HMAC, saved by `src/agent.ts` when the session is created, is the metadata key `linear_route_sig`.